Helpline banners, election information banners, memory, internal tools and many other tools' inputs and results are missing from one kind of remote session transcript in the Compliance API. The same transcripts also lack what Claude said in voice calls and Claude's earlier turns when the session was moved from another product, among other content. These are Claude Duet sessions, marked by the `product_surface` value `claude_duet`. Their coverage is in beta and, like all session endpoints, restricted to Claude Enterprise organizations.